The Schwab Advisor Services connector for Claude, which offers read-only access to Schwab Advisor Center information, has nine tools whose names begin with `schwab-as-get-`. These get tools make up part of the 24 tools in its marketplace listing, alongside the list tools and one diagnostic ping tool:

```
schwab-as-get-account-holders
schwab-as-get-balances-detail
schwab-as-get-move-money-activities
schwab-as-get-object-status-events
schwab-as-get-positions-detail
schwab-as-get-standing-authorization-detail
schwab-as-get-statuses
schwab-as-get-tax-withholding-elections
schwab-as-get-transaction-detail
```